Priya runs a small team whose Model Context Protocol (MCP) server lets assistants look up warehouse stock. A colleague heard that the request definitions in the MCP specification had been reorganized, and now wants to freeze the release schedule and block out a week for migration work.

The reorganization comes from SEP-1319, "Decouple Request Payload from RPC Methods Definition", an MCP Standards Track proposal created on 2025-08-08 with status Final. SEP-1319 is a non-breaking change for existing MCP implementations. It requires no changes from existing, compliant clients and servers, so Priya can drop the migration week and ship on schedule.

One caveat applies to her planning. SEP-1319 is preserved as a historical record of the design as accepted and does not reflect protocol changes made after finalization. For authoritative requirements, Priya checks the current MCP specification and its changelog.